Anthropic's deployment guide for the legal industry presents 12 pre-built practice-area plugins for Claude. They span Commercial, Corporate, Employment, Privacy, Product, Regulatory, AI Governance, IP (intellectual property), and Litigation work. The guide was introduced on May 15, 2026, in Anthropic's article "Deploying Claude across the legal industry," as a resource for leaders planning a Claude rollout.